Kofi loops over the subsidiaries of a construction group on Claude Enterprise, fetching plugin archives with a `read:org_audit` key created for all of the parent's linked organizations. Two subsidiaries fail: one with a 400 and one with a 404.

On the Download Plugin Version Archive endpoint of Anthropic's Plugins API, these codes point at different problems with the `organization_id` query parameter, which selects the child organization to read. A 400 comes back when the value is neither the organization's UUID nor its `org_`-prefixed ID, as happens if a spreadsheet cell holds the subsidiary's name. A 404 comes back when the organization is not a child of the key's parent, or when the Plugins API is not available there.

For the 404, Kofi checks that the subsidiary is linked under the parent, is on Claude Enterprise, and doesn't have HIPAA readiness enabled.